A SPIFFE issuer other than SPIRE can federate with the Claude API through Anthropic's Workload Identity Federation. Follow that product's own documentation to configure its OIDC discovery endpoint and the way workloads retrieve JWT-SVIDs, the signed JSON Web Tokens holding their identity. The issuer must also populate the `iss` and `iat` claims. From there, configuring Anthropic, acquiring and using the token, and scoping the federation rule proceed as they do for SPIRE.